**The OAuth credential validation endpoint and `wag` credentials**

The validation endpoint for OAuth credentials in Claude Managed Agents can't test a `wag` credential, the vault credential type for workload authorization grants (beta) on self-hosted deployments. Calling it for such a credential returns a `400` error. To check a grant, run test sessions instead, beginning with one that has only the credential's vault and asks for an MCP tool.